Precise guidance for Claude on modern Netlify patterns, APIs and best practices is the benefit that one plugin's marketplace listing claims. The mechanism it describes is on-demand loading: a skill, meaning a reference on part of the Netlify platform, gets loaded at the point where it is relevant. The Claude Code plugin that works this way is Netlify Skills.